**Q: I work entirely from the keyboard. Is Design and Slides in Claude Desktop (Claude for Government) usable without a mouse?**

Partly. With the keyboard alone, you can ask Claude to create a design or slide deck and then ask it to change what it made. Two actions need a mouse or another pointing device: editing the design or deck yourself, and exporting it. So a keyboard-only user can tell Claude to draft a poster and revise its wording, but getting that poster out as a file takes a pointing device. Design and Slides are in beta, need Claude Desktop 6.6395.0 or later, and are off until your administrators turn them on.